**Plug and Auto-fill buttons in tres-recon-gaps**

"↳ Plug" and "⟳ Auto-fill" are the two buttons found in the Actions column of every row of the tres-recon-gaps dashboard, the HTML page from the TRES Finance plugin for Claude Code that lists reconciliation gaps. "↳ Plug" has a blue outline and copies a ready-to-paste prompt for a one-time plug. "⟳ Auto-fill" has a purple outline and copies a ready-to-paste prompt for a gap-fill rule.